**Q: One of our groups seems to have lost access to Claude Code team memory. Is there an event that shows groups being added or taken off?**

Check the `claude_code_team_memory_acl_updated` activity in the Claude Compliance API feed, `GET /v1/compliance/activities`. It records that an RBAC (role-based access control) group was added to or removed from the Claude Code team-memory ACL, the access list for team memory.

Two required fields describe the change. `group_id` is the tagged ID of the RBAC group. `action` is one of `"set"`, `"removed"` or `"unspecified"`. For your case, look for `"removed"` with the group's ID, and read `actor` to see who made the change. Note that `"set"` covers both adding a group and updating one, so it doesn't always mean a new group joined the list.